Pointers in place of real file contents, inside a cloned Claude Code plugin or marketplace, follow from version 2.1.274, dated September 17, 2026. That release changed these clones so that files stored in Git LFS were left as pointers and not downloaded. To get the actual files, go to the checkout and run `git lfs pull`.